RBAC groups and roles (`.rbac_groups`, `.rbac_roles`), spend limits (`.spend_limits`) and the Claude Enterprise Analytics API (`.analytics`) are Claude Enterprise endpoints under `client.beta.organization` in current Anthropic SDK releases. A Claude Enterprise organization calls them with a scoped key that its primary owner creates in claude.ai with the matching scopes; custom-role reads use `read:members`. An `sk-ant-admin` key is not the credential here. Separately, an early-access preview lets some Console organizations use their admin credential to set, read, list and delete spend limits on their organization and workspaces.